An execution environment, in Claude Code, is the machine on which Claude edits files and runs commands. The term is separate from an interface, which is the place where a user sends prompts to Claude and watches its work, such as the terminal or the desktop app. The two can point at different machines: in an SSH session, the interface is the desktop app while the execution environment is a remote machine the user logs in to over SSH.